Stray quotation marks keep ending up in a shell variable. A developer on a meal-kit delivery service creates an agent from a bash script, pulls the ID out of the response, and strips the surrounding quotes with `sed` before the next command can use it.

With `ant`, the Anthropic CLI for the Claude API, two flags replace that cleanup. `--transform id` applies a GJSON path that selects the `id` field. `-r`, long form `--raw-output`, prints the transformed result without quotes when it is a string, as jq does.

```sh
AGENT_ID=$(ant beta:agents create --name "My Agent" --model '{id: claude-sonnet-5-6}' \
  --transform id -r)

ant beta:agents retrieve --agent-id "$AGENT_ID"
```

The variable holds the bare ID, ready to pass as a flag value. The same pairing captures any single string field. Agents are a beta resource, hence the `beta:` prefix.